`take_finished(MAX_IDLE_SECONDS)` is the step that follows the end of Claude's turn in Anthropic's Python loop for async tools on the Claude Messages API. The helper waits up to 1800 seconds for a running call to finish and returns the final results. The loop sends them as a `user` message, or exits if there are none. This limit is separate from the 600-second cap on one `wait` hold, and it should be longer than your slowest tool takes.

```python
MAX_IDLE_SECONDS = 1800

late_results = take_finished(MAX_IDLE_SECONDS)
if not late_results:
    return
add_results(late_results)
```